A prompt review and broader stop reason handling are among the additions for the oldest Haiku integrations moving to Claude Haiku 5.5. Code that calls Claude Haiku 3 or Claude Haiku 3.5 does not skip the work asked of Claude Haiku 4.5 code; it completes all of it and then goes further. The Messages API stop reasons it has to cover are `model_context_window_exceeded` and `refusal`.